A summer-camp registration tool retires last season's agent notes with a two-step script: archive first, delete afterward. The script crashed, was rerun, and archived the same memory store a second time before deleting it. The listener then waited for a second archive notice, expected one removal notice per note, and tried to load the store once the deletion came through.

All three expectations are wrong for Claude Managed Agents webhooks (beta; Claude API and Claude Platform on AWS). Archiving an already-archived store emits nothing. Deleting an already-archived store does emit `memory_store.deleted`. The deletion cascades to the store's memories and memory versions without per-memory events, so that single event is the signal for all of them.

No object remains to fetch afterward. The listener should treat `memory_store.deleted` as final and clear its local records for the store named in `data.id`.